**Q: I run purchasing. If a quality investigation in Claude for Manufacturing points at material we bought in, there's a flag that gets sourcing involved, yes?**

Yes. The root-cause-capa skill ranks candidate causes for a nonconformance, and where the leading candidate points at purchased material, it raises the supplier-caused flag. That flag starts a sourcing action. The skill's quick start labels the destination as Chain 5:

```
→ Material implicated? Raise the supplier-caused flag for Chain 5
```

The condition in the skill's description is that the leading candidate points at purchased material. The skill reads the supplier and the purchase order (PO) for the material lot from the plant's ERP system, which can be Oracle NetSuite or Infor M3.